**Questions developers ask about async tools next to server-side work**

Async tools on the Claude Messages API let an application answer a slow custom tool call with a running result (a `tool_result` with `status: "running"`) and deliver a late result afterward. Below, an "unfinished call" is a `server_tool_use` or `mcp_tool_use` block that has no result in its response.

**The response hit `max_tokens` with an unfinished call in it. Do I append it?**
No. With an unfinished call and any `stop_reason` other than `pause_turn` or `tool_use`, keep that response out of `messages`.

**My job finished just as a `pause_turn` response arrived. Can I attach the result?**
Hold on to it. Send the paused response back without a `user` message after it, and deliver the late result after the next response that isn't paused. The API accepts a result attached to the pause. The risk is that Claude, for example `claude-opus-5-6`, might take it for text inside the other tool's output, tell the user, and wait.

**Can every `tool_use` block get a running result?**
Not with programmatic tool calling. Read the block's `caller` field. If it names code execution, the call came from Claude's code, can't be async, and needs a final result.

**How long do I have to produce that final result?**
The code waits about 4 minutes. For longer work, reply inside that window with a final result that says the work is continuing. Claude can collect the output through a later tool call.

**Can I stop Claude's code from calling my slow tool?**
Yes. Leave `allowed_callers` off the tool's definition, or set it to `["direct"]`. Claude then makes the call directly, and direct calls can be async.